An equity research associate sees a rival marked "ahead" of the drug she covers and wonders whether that means it works better. In the Main rivals table of the asset-comps skill's competitive map, from Anthropic's GitHub repository anthropics/life-sciences, it doesn't. That column shows timing against the subject asset (the drug being assessed): ahead of, level with or behind it in development, judged on stage and stated milestones. It comes from `timeline` in findings.json and places drugs by development timing only, never by efficacy or safety.

Efficacy has its own column, reporting the endpoint that matters with the trial and population. The remaining columns are stage in the indication, with region and next milestone; safety; and dosing and route. A cell reads "Not publicly available" only where findings.json itself says so.